**Okay, here's my worry as someone who signs off on drafts: if I use Smarter Drafter through Claude, couldn't a made-up clause or a case citation that doesn't exist slip into the document?**

Smarter Drafter's listing in the Claude marketplace says it won't. The listing claims that every word in the output of the Smarter Drafter MCP comes from your firm's approved precedents, and it states the consequence this way: "No hallucinated clauses, no fabricated citations." The claim rests on how the work is split. Claude's role is to gather information and select the template, and the document is always generated deterministically by Smarter Drafter, the same as when the form is completed manually.